**Q: I'm adapting the Cookbook's synthetic test data code. What templating engine fills in the meta-prompt, and what goes into each slot?**

No engine is involved. In this Claude Cookbook Python notebook, `format_prompt_template_for_synth_evals` fills its meta-prompt (the instructions asking Claude for a test case) with chained string `.replace()` calls. The with-examples branch reads:

```python
examples_block = "\n".join([construct_example_block(example) for example in examples])
return (
    synth_test_data_prompt_template_with_example.replace(
        "{{PROMPT_TEMPLATE}}", prompt_template
    )
    .replace("{{CONSTRUCT_VARIABLES_NAMES}}", construct_variables_names(prompt_template))
    .replace("{{CONSTRUCT_VARIABLES_BLOCK}}", construct_variables_block(prompt_template))
    .replace("{{EXAMPLES}}", examples_block)
)
```

`construct_variables_names` returns the variable names joined by newlines, `construct_variables_block` returns a tagged skeleton for each variable, and `construct_example_block` turns one dictionary into an XML-formatted example. The no-examples branch makes the first three replacements and skips `{{EXAMPLES}}`.